**Telling when a tunnel was made and whether it is archived**

To learn whether an MCP (Model Context Protocol) tunnel in the Claude API has been archived, check one field: null means it has not been, and a timestamp such as `2019-12-27T18:11:19.117Z` gives the moment of archiving. That field is `archived_at`. The creation moment sits in `created_at`, which is always a string. Both use the RFC 3339 datetime format and belong to the `BetaTunnel` object of the research-preview Tunnels API (header `anthropic-beta: mcp-tunnels-2026-06-22`, subject to change with no deprecation period).